Structured outputs is a Claude API feature that constrains Claude's response to a JSON schema, which the request sends in `output_config.format`. A prompt can only ask for a shape, while structured outputs enforces it. Two latency savings follow. The reply consists of the JSON alone, so the model spends no time generating a preamble. The application also avoids retrying a request because the output failed to parse. One cost remains: the first request with a new schema takes longer than later ones.